A freelancer hired to build a wedding-toast writer in C# emails the client: "Please generate a key in the Console and send it over." The client, who buys Claude through Google Cloud Marketplace, replies that no such option appears.

The client is right. Claude Models on Google Cloud (Anthropic managed) has no API keys, and the Claude Console can't create any for this organization. Pasting in a key from elsewhere doesn't help either, because the platform's SDK clients ignore `ANTHROPIC_API_KEY`, `ANTHROPIC_AUTH_TOKEN` and `ANTHROPIC_BASE_URL`.

What the freelancer should ask for is `roles/claude.user` on the client's Google Cloud project, plus the project ID and workspace ID. After `gcloud auth application-default login`, the beta client gets a Google access token from Application Default Credentials:

```csharp
using Anthropic.GoogleCloud;

var client = new AnthropicGoogleCloudClient();
```